**When element references go stale in the Claude API browser toolset**

Navigation or a major re-render of the page makes an element reference stale in the Claude API's beta browser toolset, and a reference applies only to the tab where it originated. These references, for example "ref_7", come from an earlier `find` or `read_page` result. An action points at one by wrapping it in an object with `type` set to `"ref"` and the string in `ref`, which the beta Messages reference calls `BetaBrowserRefTarget`.

```json
{ "target": { "type": "ref", "ref": "ref_7" } }
```